A team building a hotel review dashboard wants scores for cleanliness, location and staff. Their Python service declares the scores as a `dict` field, and their TypeScript service uses `z.record()`. In both, the scores that Claude returns are always `{}`.

Both services use structured outputs, the Claude API feature that makes a response follow a JSON schema. A dictionary or record type names no keys, so the Claude Python and TypeScript SDKs send such a field as an object with empty `properties`. The API accepts that object, and Claude can return nothing but `{}` for it.

Since the team knows all three keys, the fix is to declare them. In Python, they replace the `dict` with a nested Pydantic model whose fields are `cleanliness`, `location` and `staff`. In TypeScript, they swap `z.record()` for a `z.object()` with the same three keys.